The cutover to a new Enterprise Frontier Safeguards (EFS) workspace, in beta on Claude Models on Google Cloud (Anthropic managed), runs through four checks:

1. Send test requests with no sensitive data, using the workspace's ID.
2. Confirm a new object under `safeguards-data/slab/` in your organization's folder of the bucket.
3. Wait 10 minutes after the first one arrives.
4. On the Claude Console's Workspaces page, verify that **Cases, transcripts** under **Data retention** shows your bucket; if not, contact your Anthropic account team.

Check 2 doesn't count when another workspace already sends data to the bucket. Ask the account team before real traffic in that case.